Seeing a thread start event in a session that has only one agent is normal for Claude Managed Agents (beta), because each session announces the execution of its primary thread. In a multiagent session the primary stream shows more, since child-thread transitions are cross-posted to it as well. The event type in both cases is `session.thread_status_running`.